Assistant-message prefill, the technique of writing the opening of the model's reply in the request, isn't accepted by Claude Fable 5.2 or Claude Mythos 5.2. A request that includes one gets a 400 error. The rule isn't new with these models, because Claude Fable 5.1 rejects prefill in the same way. Whatever the prefill was meant to achieve should be expressed as instructions in the system prompt.